`option.WithAPIKey` is a client option in the Anthropic Go SDK that sets the API key explicitly. It comes from the package `github.com/anthropics/anthropic-sdk-go/v2/option` and is passed as an argument to `anthropic.NewClient`.

```go
client := anthropic.NewClient(
    option.WithAPIKey("your-api-key"),
)
```

Use it only when a specific key must be injected into the client. For local development, the preferred form is `anthropic.NewClient()` with no arguments, which finds credentials in the environment.